# Questions about the `settings`, `skills-dir`, and `npm` marketplace sources in Claude Code

A marketplace source tells Claude Code where to get a `marketplace.json`. The three types covered here are written by hand, in `extraKnownMarketplaces`, the `strictKnownMarketplaces` allowlist, or the `blockedMarketplaces` blocklist, because `claude plugin marketplace add` doesn't produce them.

**Which fields does each type take?**
`settings` takes `name`, `plugins`, and `owner`. `npm` takes `package`. `skills-dir` takes none:

```json
{ "source": "skills-dir" }
```

**Which of them can register a marketplace?**
Only `settings` loads in `extraKnownMarketplaces`. An `npm` source fails there with `NPM marketplace sources not yet implemented`, and `skills-dir` fails with `Unsupported marketplace source type`.

**Our allowlist names a `settings` marketplace. Why doesn't the entry match?**
Compare the `plugins` values. `strictKnownMarketplaces` permits a `settings` entry only when the `name` is the same and `plugins` is identical.

**Must a block on a `settings` marketplace repeat its plugins exactly?**
No such comparison is made. `blockedMarketplaces` blocks a `settings` source that has the same `name`.

**How does an administrator control skills-directory plugins?**
Listing `skills-dir` in `strictKnownMarketplaces` allows them. Listing it in `blockedMarketplaces` prevents them from loading.

**Does an `npm` entry in a policy list do anything?**
It parses in both lists and matches nothing, since nothing registers an `npm` marketplace. This limit concerns marketplace sources; an individual plugin entry inside `marketplace.json` can still use an `npm` plugin source.